A freelancer building a remote-camera tool for a fish farm cares only about steering cameras. She wonders what to do with the video events she has no use for, such as spotlight changes or who is speaking.

The Zoom plugin's `CameraControlManager` example for the Zoom Meeting SDK leaves them as empty stubs. Its class implements `IMeetingVideoCtrlEvent`, the video callback interface, and the example labels these callbacks as required, so each is overridden with an empty body. Besides the camera control and video order callbacks, there are seven: `onUserVideoStatusChange`, `onSpotlightedUserListChangeNotification`, `onHostRequestStartVideo`, `onActiveSpeakerVideoUserChanged`, `onActiveVideoUserChanged`, `onUserVideoQualityChanged` and `onVideoAlphaChannelStatusChanged`.

```cpp
void onUserVideoStatusChange(unsigned int userId, VideoStatus status) override {}
void onSpotlightedUserListChangeNotification(IList<unsigned int>* lst) override {}
void onHostRequestStartVideo(IRequestStartVideoHandler* handler) override {}
void onActiveSpeakerVideoUserChanged(unsigned int userid) override {}
void onActiveVideoUserChanged(unsigned int userid) override {}
void onUserVideoQualityChanged(VideoConnectionQuality quality, unsigned int userid) override {}
void onVideoAlphaChannelStatusChanged(bool isAlphaModeOn) override {}
```

She copies these lines into her own class.